**`Plugin "<name>" not found in marketplace "claude-plugins-official"`**

`Plugin "<name>" not found in marketplace "claude-plugins-official"` can appear in Claude Code when you try to install the skill-creator plugin, which runs evals on skills. It suggests that your local copy of the marketplace catalog may be out of date. Refresh the catalog at the Claude Code prompt, then retry the install:

```text
/plugin marketplace update claude-plugins-official
/plugin install skill-creator@claude-plugins-official
```